The advice to match your prompt style to the output you want rests on one observation: the formatting of a prompt might influence the formatting of Claude's reply. It applies to current Claude models, including Claude 4.6 and later models and Claude Haiku 4.5. In practice, stripping Markdown out of your prompt can reduce the Markdown that appears in the response. The effect is a possibility and not a guarantee, and it is one of several ways to steer format.